To see which managed settings a Claude Code session resolved, an administrator can have them attached, redacted, to the `managed_settings_resolved` OpenTelemetry log event, along with a SHA-256 digest computed over the unredacted settings. The option is off unless enabled, needs v2.1.274 or later, and can't be switched on from project or local settings. From the shell, user settings, or managed settings, give `OTEL_LOG_MANAGED_SETTINGS` the value `1`.

```json
{
  "env": {
    "OTEL_LOG_MANAGED_SETTINGS": "1"
  }
}
```